**What is the Hugging Face Skills plugin for Claude, in short?**

Hugging Face Skills is a plugin listed in the Claude plugin marketplace. Its listing describes it as providing core Hugging Face Hub operations through the hf CLI, Hugging Face's command-line interface. The operations named there include skill installation, repo management, jobs, datasets, models, Spaces, and discovery. The listing also presents the plugin more broadly as a suite of AI/ML capabilities for working with the Hugging Face ecosystem, organized into 8 specialized skills, one of which handles Hub operations via that CLI. Using it requires a Hugging Face account with an HF_TOKEN for authentication.